**Typing the helper's name when the list shows only files**

Joon, a backend developer and fast typist, would rather not pick from menus. He starts typing his helper's name after `@agent-`, notices that the suggestion list offers only files, and deletes the text, assuming that he has the syntax wrong.

The syntax was fine. Claude Code lets him type a mention of a subagent (a specialized assistant that Claude runs for a task) by hand, without the picker. For a local subagent the form is `@agent-<name>`. For a plugin subagent it is `@agent-` followed by the scoped name, which includes the plugin's name:

```text
@agent-code-reviewer look at the auth changes
@agent-my-plugin:code-reviewer look at the auth changes
```

While he types this form, the typeahead shows file matches rather than agents. Joon can ignore them, because the agent mention still resolves when he submits the message.